**Usage and cost reports marked legacy in the Anthropic Go SDK**

*Our billing dashboard calls the usage and cost reports through the Go SDK, and after upgrading I see them described as legacy. What's the story, and can I break numbers down by parent organization?*

The legacy label dates from version 2.2.0 of the Anthropic Go SDK, released 2026-10-23. It added usage and cost reports by dimension and, in the same change, marked the older reports as legacy. That version also added support for message threads.

Parent organizations came afterward. Version 2.8.0, from 2026-11-09, added both filtering and grouping by parent organization to the usage and cost reports, so your dashboard needs at least 2.8.0 for that breakdown.